**Q: I've built multi-agent pipelines before and expected a job queue somewhere. In the road trip planner quickstart I see none, and I believe the review even survives a page refresh. True?**

True on both counts. The plan review in `managed-agents/roadtrip-planner` (anthropics/claude-quickstarts) costs one extra agent, the Plan reviewer, and needs no queue, no webhook and no second session.

The reviewer's thread lives inside the same Claude Managed Agents session as the planner. Its lifecycle events cross-post to the event stream that the page already holds open. The messages between the two agents are persisted events, so the exchange survives a reload like everything else in the chat.